**Grouped statistics for a Sentry organization**

To break Sentry totals down by `project`, `outcome`, `reason` or `category`, supply `groupBy` (more than once if needed) together with a `field` of `sum(quantity)` or `sum(times_seen)`. Neither may be left out. A `category` of `error`, `transaction`, `attachment`, `replay`, `profile` or `monitor` can be added, as can an `interval` of `1h` or `1d`. Project event counts also exist at the legacy `/api/0/projects/{org}/{project}/stats/`. The grouped query, per the sentry-api skill in Anthropic's claude-tag-plugins repository, goes to `stats_v2/`:

```
GET /api/0/organizations/{org}/stats_v2/?groupBy=project&groupBy=reason&field=sum(times_seen)&category=error
```